**Q: While running the Programmatic Tool Calling notebook from the Claude Cookbook, I noticed each tool call in the printed box says "Caller: model (direct)". What is that telling me?**

It means the model itself issued the call. The label comes from the tutorial's Python visualization helper, which displays Claude API responses as a tree with token counts, stop reason and content blocks. In the baseline run (published November 24, 2025, with `claude-sonnet-4-6`), which uses traditional tool calling, every call shown carried this label, including `get_team_members` and all eight `get_expenses` requests. Programmatic Tool Calling (PTC) is the other approach that the tutorial teaches: there, Claude writes code that calls tools from within the Code Execution environment, so each invocation doesn't need a round trip through the model.